**Why did Anthropic build admin controls for Claude Cowork at all?**

Anthropic tied them to what it saw among early enterprise adopters. On April 9, 2026, it said that these companies, after watching Claude Cowork take hold in one team, often wanted to roll it out more broadly. A wider rollout raised three kinds of questions: who gets access, how spending is managed, and how to see what is happening across teams. Anthropic's stated view was that deploying agents with Claude Cowork's capabilities across an organization "requires governance and visibility for admin teams."